A restaurant group's area manager posts "Delivery is late again at the Elm Street location" in a Slack channel, tagging nobody. A minute later Claude has opened a thread under it with suggestions, and the staff wonder who asked.

No one needed to ask. Each channel has a Claude Tag setting called **How Claude participates**, which decides whether Claude in Slack may reply to top-level messages that lack an @-mention. The default is **Respond automatically**, which explains the thread. Switching the setting to **Only when @-mentioned**, in the channel where the replies appear, is the fix.

One more cause is worth checking. If someone has told Claude which kinds of untagged messages to answer in that channel, Claude answers those kinds as well.